**`tool_use` and `server_tool_use` from a model that declined**

A `tool_use` block that precedes the last `fallback` block is removed when the assistant turn goes back to the Claude API, and no `tool_result` is sent for it. A `server_tool_use` block in that position depends on its result: keep the two together when a result exists, and drop the block when none does. The `fallback` block marks a handover between models in server-side fallback (beta), and these edits arise only after a refusal partway through a stream.